**Design note: an agent configuration report on Google Cloud**

*Goal.* Produce a table that shows each managed agent's model settings and default tool permission policy, for a workspace on Google Cloud (Anthropic managed).

*Data source.* The report reads List Agents, which the Managed Agents beta exposes as `GET /v1/agents`. The endpoint is paginated, so the job treats each response as one page of the list. On Google Cloud the `/v1/agents` path follows `/invoke` in a URL that names the project and the workspace, and the bearer token comes from gcloud:

```bash
curl https://claude.googleapis.com/v1/projects/$ANTHROPIC_GOOGLE_CLOUD_PROJECT/locations/global/workspaces/$ANTHROPIC_GOOGLE_CLOUD_WORKSPACE_ID/invoke/v1/agents \
    -H 'anthropic-version: 2026-10-21' \
    -H 'anthropic-beta: managed-agents-2026-04-01' \
    -H "Authorization: Bearer $(gcloud auth application-default print-access-token)"
```

*Model columns.* The endpoint's example response nests model settings in an object, so one text column would not hold them. The report splits `model` into four columns: `id` (`claude-opus-5-5` in the example), `effort.type` (`low`), `speed` (`standard`) and `inference_geo`.

*Tool columns.* The `tools` array of the example agent contains one toolset:

```json
{
  "configs": [],
  "default_config": {
    "enabled": true,
    "permission_policy": {"type": "always_ask"}
  },
  "type": "agent_toolset_20260401"
}
```

For entries of type `agent_toolset_20260401`, the report records `default_config.enabled` and `default_config.permission_policy.type`. The policy is an object, so `always_ask` is read from its `type` field. The `configs` array is empty in the example, and the report stores it as raw JSON without interpreting it.

*Configuration.* The job needs `ANTHROPIC_GOOGLE_CLOUD_PROJECT`, `ANTHROPIC_GOOGLE_CLOUD_WORKSPACE_ID` and gcloud application default credentials. The location segment of the URL is the literal `global`.